A game studio's build-status server is connected through a Claude Enterprise MCP tunnel on Docker Compose. Midway through swapping the tunnel's certificate authority (CA), the new certificate passed its `openssl verify` check, and the developer's plan is to wait a while and assume the proxy picked it up.

The proxy's log gives a definite signal. Rerun this from the deployment directory:

```bash
docker compose logs --since 1h mcp-proxy
```

Look for `TLS certificate reloaded` with a time later than the setup run; an earlier line doesn't count. If 2 minutes pass without it, create the proxy and tunnel client containers again instead. The studio added two more hosts to its install, so the developer also copies the new certificate to each of them. These steps hold whether setup created the CA or the studio supplied a CA and its key.